`coding_rules.md` is a reference file inside the ap-processor skill of Anthropic's small-business plugin, which lives in the GitHub repository anthropics/knowledge-work-plugins. Its full path is `small-business/skills/ap-processor/reference/coding_rules.md`. The file sets out how Claude should code each vendor bill, meaning how to assign it to the right account, class and job. It covers the order of evidence, a confidence threshold, job and class splits, categories that routinely go wrong, recurring bills and a worked example.